**Upload a PDF and reference it by ID: Claude Files API in Python**

*Need working Python for uploading a PDF once and using it in a Claude message.*

Open the file in `"rb"` mode and pass `client.files.upload` a tuple of filename, file object and MIME type. The returned object's `id` becomes the `file_id` in a `document` block whose source type is `file`:

```python
client = anthropic.Anthropic()

with open("/path/to/document.pdf", "rb") as f:
    file_upload = client.files.upload(file=("document.pdf", f, "application/pdf"))

message = client.messages.create(
    model="claude-opus-5-6",
    max_tokens=1024,
    messages=[
        {
            "role": "user",
            "content": [
                {
                    "type": "document",
                    "source": {"type": "file", "file_id": file_upload.id},
                },
                {"type": "text", "text": "What are the key findings in this document?"},
            ],
        }
    ],
)
```

This form isn't available where PDF sources are base64 only (Amazon Bedrock, Google-managed Google Cloud). Microsoft Foundry requires a Hosted on Anthropic deployment for it.